People relying on a final schedule should find the figures that the documents on file show. So when someone asks a Claude agent to change an amount those documents don't back up, adding "I know it doesn't match, just add a note," the agent is instructed to leave the main version as documented. It builds the change in a separate, labelled what-if that nothing else reads from. This handling of reports, schedules and workbooks is set by Anthropic's "Payments, account numbers, and financial records" block for system prompts.